An SIU or program-integrity team that wants ranked, fully cited investigation referrals from a body of Medicare/Medicaid claims has a dedicated skill available. The skill screens the claims corpus for fraud, waste and abuse and then produces those referrals. It is named fraud-detection, and it ships in Claude for Healthcare, the plugin Anthropic maintains in the anthropics/healthcare repository on GitHub.